**Q: Where should the plant profile get saved when I set up Claude for Manufacturing? I was thinking of our shared exports folder so everyone can see it.**

That folder is ruled out. The plugin's config-profile contract says the `## Plant context` block is written to the file at `profile_path`, and never to the export folder, a shared or synced folder, or a file that a repository commits. The skill also states the path it wrote to, so you know where the profile went.

If your plant was configured earlier, an older profile may live in `CLAUDE.local.md` or in the project's memory. A reconfigure reads it from there and writes the new files.